**Which companies were behind the November 4, 2026 additions to Claude Marketplace?**

Anthropic grouped the new agents and products on Claude Marketplace, its catalog of partner tools and services, into four categories. For securing code and systems, the additions came from Chainguard, Checkmarx, Cyera, Rubrik and Tanium. Datadog and Netlify supplied development infrastructure for engineering teams. AirOps, Runway and Webflow provided tools for marketing and creative work. The productivity apps came from Asana, Glean, monday and Zoom. Security was the largest group, with five of the companies.